**Q: Cobrowse SDK init in the Zoom plugin's form assistant sample: what's the callback shape?**

The Form Completion Assistant quick start in the partner-built Zoom plugin (Anthropic's knowledge-work-plugins repository) calls `ZoomCobrowseSDK.init` with a settings object and a callback. That callback receives a single object destructured into `success`, `session` and `error`. When `success` is true, the code stores `session` in a variable named `sessionRef` and registers event handlers on it with `session.on(...)`. Here `showBanner` and `trackEvent` are the app's own functions:

```javascript
let sessionRef = null;

ZoomCobrowseSDK.init(settings, function({ success, session, error }) {
  if (success) {
    sessionRef = session;

    session.on("agent_joined", () => {
      showBanner("Support agent is now helping you");
      trackEvent("form_assistance_started");
    });
  }
});
```

Keeping the reference lets the page's buttons start and end the session later.